**Tags on remote sessions in the Compliance API**

The Compliance API gives Claude Enterprise organizations read-only access to remote sessions, such as Cowork sessions that run in the cloud. Coverage of some products is in beta. A tag is a label, such as a cost code, that a user sets on a session. Two conditions apply to the session: the user must own it, and it must not be in a project. Tags are available to eligible Claude Enterprise organizations.

Both remote session endpoints carry a `tags` object, in the same format as the `tags` object on a chat. The endpoints are `GET /v1/compliance/apps/sessions/remote`, which lists metadata, and `GET /v1/compliance/apps/sessions/remote/{session_id}/messages`, which returns a transcript. A tagged list entry contains a field like this:

```json
"tags": {
  "cost_code": "CC-4410"
}
```

An untagged session shows `{}`, but the empty object has other possible causes. It can appear when the session belongs to a project, when it is stored under a customer-managed encryption key, or when its organization isn't eligible for tags. These cases are examples, so the list may not be complete.

A read failure looks different from an empty object. When the API can't read the tags of a single session, the entire request fails with a 503 error, and the client should retry it with backoff.

For the current tags of one session, fetch its transcript and read `session.tags`. The transcript response always reports `claude_project_id` as `null`, so it cannot show whether a project accounts for a `{}` value. The list endpoint answers that question.